An IT administrator is cataloging the add-ons that staff use with Claude. For the events team's entry, she has already logged the seating, bulk editing and copying actions, and she needs the remaining names for creating items, importing and counting.

The add-on is the RSVPify connector, which lets Claude work in the RSVPify event operations platform. Its Claude marketplace listing also includes these tools:

```
build_agent
complete_import
counts_by
create_agenda_item
create_block
create_campaign
create_contact
```

Four begin with `create_` and name an agenda item, a block, a campaign and a contact. The other three are `build_agent`, `complete_import` and `counts_by`. She copies the identifiers exactly as written, in lowercase with underscores, and places them in her catalog beside tools such as `check_in_guest`, `bulk_tag_guests` and `clone_event` from the same RSVPify listing.